**Q: Claude API eval, retries with backoff already in place. Anything about the retries worth logging?**

Log the attempt count on every result row. That one field does two jobs.

First, it lets you exclude retries from latency. Model latency should time only the final successful request, and if retry time is mixed in, the variant that hit more transient errors looks slower than it is.

Second, it makes "attempts run vs attempts scored" visible in the data itself. Suppose a row shows three attempts and one grade: you can see directly that two attempts were made without being scored. When the count is missing, that gap surfaces only on the bill, where you can't easily tie it back to particular cases or variants.